The Bitsight MCP server, which connects Claude to an organization's Bitsight data and the full Bitsight API, exposes nine tools. As shown on the Bitsight listing in the Claude marketplace, their names are:

- `invoke_mutate_api`
- `invoke_query_api`
- `list_api_groups`
- `list_apis`
- `read_api_schema`
- `resolve_term`
- `search_apis`
- `search_kb`
- `submit_api_advice`